Product counsel at a company that runs a gradebook service for school districts gets a district's data contract to review. The service stores students' records on the schools' behalf, and he wants to know what the contract has to address.

Anthropic's claude-for-legal repository includes a privacy-legal plugin whose dpa-review skill asks whether processing touches education records held by a school or by a service provider acting for a school, the FERPA category. If it does, the skill says the Data Processing Agreement needs three elements. The first is a "school official" / directory-information framing consistent with 34 C.F.R. § 99.31. The second is parental-consent flow-through. The third is handling of state student-privacy analogs, and the skill names NY Ed Law 2-d, CA SOPIPA and IL SOPPA.

This question comes before the term-by-term review, because a generic playbook may not cover it.